**When a skill description only works on the prompts it was tuned for**

Tuning an Agent Skill's `description` against the whole collection of test prompts can produce wording that handles those exact phrasings and breaks on unfamiliar ones. That outcome is overfitting. The remedy is to hold back roughly 40% of the eval queries purely for checking that changes generalize, while roughly 60% are used to find failures and steer revisions. The larger group is the train set, and the held-back group is the validation set.